In Claude Code v2.1.238 to v2.1.260, users could choose how far `Ctrl+W` erased in the prompt. The alternative to deleting just the previous word was deleting everything back to the previous whitespace. That longer reach was turned on by setting `keybindingFlavor` to `"readline"` in a settings file. Later versions ignore the choice: as of v2.1.261 the key is deprecated, and readline conventions, as in Bash, always govern word editing.